**Sending async results in a conversation with thinking blocks**

Appending new content to the end of a conversation differs from altering what came earlier, and async tools in the Claude Messages API deliver results by appending. Both a running result for an unfinished call and a late result for an earlier call count as new trailing content. That is why they pass the prefix check of preserved thinking, a feature that works with async tools. No single consequence applies when the check fails, since it varies by model.